**Writing my own `wait` function for Claude async tools: needed or not?**

*I'm adding async tools to a Messages API app and started drafting a custom tool called "wait" with a description and JSON schema. Am I on the right track?*

You can drop that draft. The wait tool is declared by type: `wait_20261101`, with the name `wait` and a `max_wait_seconds` parameter. In Anthropic's Python async tool loop example, the entry has those three fields only, and it goes last in `tools`, after the custom tools:

```python
MAX_WAIT_SECONDS = 600

tools = [
    # your custom tools come first
    {"type": "wait_20261101", "name": "wait", "max_wait_seconds": MAX_WAIT_SECONDS},
]
```

Your loop still answers the wait calls, which are Claude's calls to this tool. Use a model that supports async tools.